# Lab exercise: print your first Claude SDK spans from a C# console app

The goal of this lab is to see OpenTelemetry spans from the Anthropic C# SDK in a terminal, together with one span of your own. A span is a timed record of one operation, and a tracer provider is the object that collects spans from named sources and passes them to an exporter.

**Step 1. Add the imports.**

```csharp
using Anthropic;
using System.Diagnostics;   // ActivitySource, Activity
using OpenTelemetry;
using OpenTelemetry.Trace;
```

Two more namespaces come up in tracing code that goes further than this lab: `Anthropic.Core` holds `OpenTelemetryContentMode`, and `OpenTelemetry.Context.Propagation` holds `TraceContextPropagator` and `PropagationContext`.

**Step 2. Build the provider with two sources.** The pattern `com.anthropic.sdk.csharp*` selects the SDK's spans, and `MyService` is the name that your own spans will use. The console exporter prints each span.

```csharp
using var tracerProvider = Sdk.CreateTracerProviderBuilder()
    .AddSource("com.anthropic.sdk.csharp*")
    .AddSource("MyService")
    .AddConsoleExporter()
    .Build();
```

**Step 3. Create the client.** Order matters here: the provider has to be registered ahead of the first call that you want traced. Once it is, the client needs no tracing arguments.

```csharp
AnthropicClient client = new();
```

**Step 4. Make a call inside your own span.** This one sends an event to an existing session through the beta Sessions API, with `parameters` holding a `user.message` event.

```csharp
var source = new ActivitySource("MyService");

using (source.StartActivity("summarize_issues"))
{
    await client.Beta.Sessions.Events.Send(session.ID, parameters);
}
```

**Check your result.** The console should show a `summarize_issues` span and the SDK's span for the call made within it. Confirm that the string given to `ActivitySource` in step 4 is the same one added with `AddSource` in step 2.